# Steering how Claude targets a page: advice for prompt authors

With the browser use tool (`browser_toolset_20260801`), a supported model such as `claude-opus-5-5` can point at something in two ways: by element reference or by viewport coordinate. It uses both and switches according to what the page exposes. Your prompt and your executor's output influence the choice, so they deserve some thought.

References originate in `read_page` and `find`, whose output tags each element:

```text
textbox "Search docs" [ref_3]
button "Search" [ref_4]
```

Such a tag can become the target of a click, `hover`, `scroll_to`, `form_input` or `file_upload` call, or the `ref` parameter of `read_page` to fetch just that subtree.

A prompt for an ordinary form-filling task might include:

> Read the accessibility tree before taking a screenshot. On long pages, use `read_page` with `filter: "interactive"` or a container's reference. Act on references where they exist.

Each sentence has a reason. A tree read of a typical page often takes fewer input tokens than a screenshot and produces references that are usable at once. A filter or container `ref` keeps the output focused on large pages. References hold up through reflows and layout shifts that make pixel positions fragile, and they reach controls that are awkward for a pointer.

Do not ban the alternatives. Screenshots are still the correct observation when images, visual layout or rendering state matter. Coordinates are the fallback for anything the tree leaves out, and several kinds of content often have no useful node: canvas-rendered interfaces, embedded video or remote-desktop surfaces, heavily virtualized lists and elements inside cross-origin iframes. For these, `claude-opus-5-5` relies on `screenshot`, `zoom` and coordinate clicks, and your executor determines which frame each coordinate falls in.